**Which beta covers tool execution on your infrastructure**

Beta is the availability level wherever Claude agents can execute tools in a sandbox you host. That holds on Claude Platform on AWS, on Claude Models on Google Cloud (Anthropic managed) and on the Claude API. The capability, called self-hosted sandboxes, is one part of Claude Managed Agents, so it falls under the Managed Agents beta and uses that beta's header value, `managed-agents-2026-04-01`.